A property management app lets agents file maintenance tickets from inspection reports. After a large batch, one leaking faucet has two identical tickets.

The batch ran as a workflow run in Claude Managed Agents (beta), where the agent writes a program that spreads work over many agents, each in its own session thread. A run can create more than one thread for the same piece of work, so the ticket tool may be called twice for a single report.

The tools that agents call should be safe to call twice, and that safeguard belongs in the developer's own tool code. Here, the ticket handler could look for an existing ticket tied to the same report and issue, and return it instead of creating another.